**Q: What can I put in the roster when I configure several agents to work together in Claude Managed Agents?**

Each entry in a multiagent roster is a `BetaManagedAgentsMultiagentRosterEntryParams` value in the beta Sessions API, and it can take four forms:

- A plain string holding an agent ID.
- A versioned agent reference, `BetaManagedAgentsAgentParams`.
- `self`, represented by `BetaManagedAgentsMultiagentSelfParams`.
- An advisor, `BetaManagedAgentsAdvisorParams`.

The last form differs in kind from the others. In Managed Agents, an advisor is a platform roster entry for a model that the session's primary thread may consult mid-turn. The overall multiagent orchestration configuration has its own type, `BetaManagedAgentsMultiagentParams`.